An AWS region and a session ID are the two variable parts of the URL used to delete a Managed Agents session on Amazon Bedrock. The region sits between `bedrock.` and `.amazonaws.com`, and the session ID ends the path. In curl, with headers and authentication options still to be added, the request begins:

```bash
curl https://bedrock.$AWS_REGION.amazonaws.com/anthropic/v1/sessions/$SESSION_ID \
    -X DELETE
```

This URL and method come from the example request for the Claude API's beta Delete Session (Amazon Bedrock) endpoint.